A network technician at a school asks Claude why the Wi-Fi keeps dropping in one building. She has already told Claude how long the answer should be and how to format it, yet what she really needs is an investigation that looks at several possible causes.

Process steps are the tool for this. They are specific steps in the prompt that make Claude think through options before its final response. They are particularly valuable for troubleshooting complex problems, decision-making scenarios, critical thinking tasks, and situations where Claude should consider multiple perspectives. Her problem is the first kind:

```
Help me find why Wi-Fi drops in the east building.

1. List possible hardware causes
2. List possible configuration causes
3. Consider usage patterns at peak times
4. Rank the causes and suggest what to check first
```

She can keep her format guidelines too, since the two approaches are often used together.